A tutoring marketplace has an older internal script that talks to its scheduling server with `streamablehttp_client`. A developer borrowing that script's environment for a new agent worker notices newer code spelling the function with an extra underscore and suspects a typo.

The difference is a rename. Version 1.24 of the Python `mcp` package, the Model Context Protocol (MCP) SDK, changed `streamablehttp_client` to `streamable_http_client`, so importing the new name requires 1.24 or later.

To wrap an MCP server as custom tools for Claude Managed Agents (beta), install the Anthropic SDK's `mcp` extra together with that minimum version:

```bash
pip install "anthropic[mcp]" "mcp>=1.24"
```

```python
from mcp.client.streamable_http import streamable_http_client
```

Both the script that declares tools on the agent and the self-hosted worker that serves them use this import.